`cma-server sched ... runs` lists the open dynamic workflow runs (beta) on a self-hosted Claude Managed Agents server. On Docker Compose, issue it from the directory that holds `docker-compose.yml`:

```bash
docker compose exec cma-server sh -ec '
  case "$(uname -m)" in x86_64) plat=linux_amd64 ;; aarch64) plat=linux_arm64 ;; esac
  exec "/opt/cma-server/bin/$plat/cma-server" sched -config /etc/cma-server/config.yaml runs'
```

The `case` statement picks the binary's directory. `plat` becomes `linux_amd64` when `uname -m` reports `x86_64` and `linux_arm64` when it reports `aarch64`.